**Q: I found a skill called choose-zoom-approach in the Zoom plugin. What does it do?**

It helps choose the right Zoom architecture for a use case. The skill belongs to the partner-built Zoom plugin in Anthropic's knowledge-work-plugins GitHub repository, a Claude plugin for planning, building and debugging Zoom integrations. According to its description, it applies when deciding between REST API, Webhooks, WebSockets, Meeting SDK, Video SDK, Zoom Apps SDK, Zoom MCP, Phone, Contact Center, or a hybrid approach.

The frontmatter at the top of its `SKILL.md` file includes these lines:

```yaml
name: choose-zoom-approach
user-invocable: false
```

The `user-invocable` field is set to `false` for this skill.